Procurement at a sporting-goods wholesaler keeps a register of every vendor feature in use, with a maturity column and a column for governing terms. The developer of the company's internal supplier-email drafting tool has to fill in a row before switching on Anthropic's safeguards and isn't sure what to enter.

The row is for Enterprise Frontier Safeguards on Claude Platform on AWS. Its maturity is beta. It is available under the company's agreement with Anthropic, and examples of the terms involved are the Internal use only terms, the Commercial Terms of Service (https://www.anthropic.com/legal/commercial-terms), and the Service Specific Terms (https://www.anthropic.com/legal/service-specific-terms). Those three are examples, so the developer should point procurement to the company's own agreement with Anthropic as the governing document.